Translators using a subtitle-localization tool often stop halfway through a film and resume the next morning. The tool saves the Opus 5.5 conversation, reasoning included, and posts it again when work restarts. Its developer asks what the Claude API does with those saved `thinking` blocks.

Opus 5.5 uses preserved thinking, so two separate checks apply. In the first, the API recomputes a record of the conversation from the request exactly as it arrived, meaning the top-level `system` prompt, the set of `tools` and the messages before each block, and requires it to match what the block's `signature` recorded. The second is a model check, which decides whether the current model can read the block at all.

Resuming safely therefore means sending back the saved transcript unaltered. Any change of model is judged by the second check on its own terms.